**Q: Roboflow plugin for Claude: which tools cover agent chat, conversations and workflow publishing?**

Four tools in the Roboflow plugin's Claude marketplace listing begin with the prefix `agent_`:

- `agent_chat`
- `agent_conversation_get`
- `agent_conversations_list`
- `agent_workflow_publish`

The spelling differs between the two conversation tools: the `get` tool uses the singular "conversation," while the `list` tool uses the plural "conversations." Among the four, `agent_workflow_publish` is the one whose name refers to workflows, and building workflows is one of the things that the listing says an AI agent can do once it is connected to Roboflow. These tools appear on the listing together with annotation, auto-labeling and device tools.